**Q: As far as I know, loading tools on demand only works if Anthropic's servers do the searching. Is that the whole story?**

There's a second route. The built-in tool search tool on Claude Platform does run server-side, in a regex variant (`tool_search_tool_regex_20251119`) and a BM25 variant (`tool_search_tool_bm25_20251119`), both available on Claude 4.5 and later models. A developer can also implement a custom tool search that runs client-side, in their own application. That leaves you two ways to approach on-demand tool loading: include one of the built-in variants in `tools` and let the API run the search, or write the search step yourself.